`anthropic-user-profile-id` needs special handling at platforms that pass end customers' HTTP headers through to Claude. For Enterprise Frontier Safeguards (EFS, beta) requests on Claude Models on Google Cloud (Google managed), this header names the user profile of the end customer being served. A forwarding platform must overwrite it with that end customer's profile ID, which starts with `uprof_`, instead of relaying the incoming value.